Enterprise Data Controls comes to a Claude Platform organization through acceptance of the EFS and Enterprise Data Controls terms. That single acceptance also gives the organization Enterprise Frontier Safeguards (EFS), the beta Zero Data Retention offering that writes Sealed Safety Data (encrypted prompts, responses and model reasoning) to the organization's own bucket. An Organization Admin accepts from the Programs page in the Claude Console once Anthropic has confirmed eligibility. On the EFS side there is a condition: accepting the terms gives EFS access only to organizations that don't process protected health information (PHI).